Omar looks after an online bookstore that has a development copy, a staging copy and the live site. He does not want three nearly identical Claude Code commands; he wants one that adjusts to whichever target he names.

An environment-aware plugin command solves this by using its argument to pick a configuration file. The command-development reference in Anthropic's plugin-dev plugin recommends the pattern for commands that behave differently per environment. `$1` is the first argument, and `${CLAUDE_PLUGIN_ROOT}` is the plugin directory's absolute path:

```markdown
---
description: Deploy based on environment
argument-hint: [dev|staging|prod]
---

Environment config: @${CLAUDE_PLUGIN_ROOT}/config/$1.json

Environment check: !`echo "Deploying to: $1"`

Deploy application using $1 environment configuration.
Verify deployment and run smoke tests.
```

When Omar passes `staging`, the file reference loads `config/staging.json` from the plugin.